A commercial director charges one markup on most work, less for a large account and more for prototypes. He doubts that a single stored figure can express that.

The Claude for Manufacturing plugin stores margin rules as JSON because margin is rarely one number. There is a `default` margin, plus `by_customer` and `by_job_type` objects holding the margins that differ. The shape is the same on both storage routes. As an environment variable:

```
MFG_MARGIN_RULES='{"default":0.32,"by_customer":{"EXAMPLE-AEROSPACE":0.28},"by_job_type":{"prototype":0.45}}'
```

And as a confirmed line in the plant profile:

```markdown
- **Margin rules:** confirmed `{"default":0.32,"by_customer":{"EXAMPLE-AEROSPACE":0.28},"by_job_type":{"prototype":0.45}}` - given by Pat Doyle, 2026-10-02
```

He does not have to write JSON himself. The `onboarding` skill asks for a default plus any customer or job type that differs, and writes the answer in this shape.